# Worked example: a cloned repository where Claude Code seems to ignore the setup

Priya clones her team's repository, starts Claude Code, and finds that several configured features are inactive. The relevant files are:

```
.mcp.json
.claude/settings.json
.claude/settings.local.json
.claude/skills/release.md
.claude/skills/changelog/SKILL.md
api/CLAUDE.md
```

She runs `/skills` and sees no `release` skill. Claude Code expects each skill to be a folder with `SKILL.md` inside, so she moves the file to `.claude/skills/release/SKILL.md`.

The `changelog` skill is listed, yet Claude never uses it. Its badge reads "user-only", which means Claude will not trigger it on its own, and its frontmatter contains `disable-model-invocation: true`. Had that line been absent, her next suspect would have been a description that does not match how she phrases the request.

Next, a value in `.claude/settings.json` appears to do nothing. The same key turns up in `settings.local.json`, which overrides `settings.json`. Her own `~/.claude/settings.json` could not have won, because both of those files override it.

The project MCP server in `.mcp.json` offers no tools. Priya remembers rejecting it when Claude Code asked. Tools from a project server stay absent when the server is unapproved or rejected, so she approves it.

Finally, Claude overlooks the conventions in `api/CLAUDE.md`. A subdirectory's `CLAUDE.md` is not read at session start, because it loads on demand. She asks Claude to read another file in `api/`, and the subdirectory's instructions load.